**`/mnt/session/outputs` and its read-only counterpart**

`/mnt/session/outputs` is the sandbox directory for results on a self-hosted Claude Managed Agents server. Whatever an agent writes there, clients can download through the Files API, which is in preview. The server informs the agent that this directory exists. Input arrives at a different path, `/mnt/session/uploads`, which contains the files attached to the session as resources and can't be written to. Both paths depend on file copying, which starts with the Files API on Docker Compose and must be turned on separately on Kubernetes.